**How descriptive can metric labels get? I'd like units and a short definition right there in the eval chart.**

Hold each `label` to 14 characters or fewer. The full viewer for `/claude-api build-eval` evals has a legend of limited width, and longer labels are truncated with an ellipsis. "Tone match" (10 characters) fits, whereas "Tone match vs. brand guide" does not.

The labels live with the metric ids under `metrics` in `.claude/hillclimb/<flow>/_state.json`. Everything else you wanted to say, including qualifiers, units and definitions, goes in `metrics.md`. So keep "Tone match" as the label, and explain in `metrics.md` what scale it uses and what earns a full score.